**Model selection as a way to reduce Claude latency**

Model selection is a key way to reduce latency in an application built on Claude. Claude models differ in their capabilities and performance characteristics, so the choice should follow the specific requirements of the use case. The goal is the best balance of speed and capability rather than speed alone. The Claude Cookbook guide "Retrieval augmented generation" (July 2, 2024) included this advice in its evaluation data.